**What does `--admin` actually change?**

*A teammate told me to run `ant auth login --profile admin --admin`. I assume it just swaps my normal scopes for admin ones in that profile?*

It adds a scope and replaces nothing. On Anthropic's `ant` CLI, `--admin` puts `org:admin` on top of the scopes that a sign-in already requests. A usual sign-in works in one workspace, whereas this one can make changes across your whole organization.

The command has a second effect: `admin` becomes the CLI's active profile, and your other shells use it as well. Any client in those shells that relies on the active profile, such as `ant` itself, can run as an admin until you switch back. Note the active profile with `ant profile list` beforehand, and make restoring it part of your cleanup once the admin work is done.